**First steps when adding memory to a project**

To prevent cross-contamination between projects, an application that gives Claude persistent notes should isolate each project's memory from the others. Within a project, one file holding learned patterns is the suggested way to begin, for instance `/memories/patterns.md`. Both recommendations came from the Claude Cookbook tutorial on memory and context management, dated May 22, 2025 and written for Claude Sonnet 4.6. They apply to the Claude API memory tool (`memory_20250818`), then in beta, whose storage is controlled by the developer's application.